An afternoon of edits to `CLAUDE.md` leaves two versions available: the one in the last git commit and the one on disk. Measuring the token change for `claude-opus-5-6` means counting each and taking the difference, since the Claude API's token counting endpoint is stateless. Python's `subprocess` module fetches the committed text, and the Anthropic Python SDK's `client.messages.count_tokens` does the counting.

```python
import subprocess
from anthropic import Anthropic

client = Anthropic()

def count(text: str) -> int:
    return client.messages.count_tokens(model="claude-opus-5-6", messages=[{"role": "user", "content": text}]).input_tokens

committed = subprocess.check_output(["git", "show", "HEAD:CLAUDE.md"], text=True)
working = open("CLAUDE.md").read()
print(count(working) - count(committed))
```